# Lab: watch an agent choose between reading alone and starting a run

**Goal.** See how the `system` prompt governs dynamic workflows in Claude Managed Agents (beta). You need the Python SDK at 1.13.0 or later. The lab does not apply to Amazon Bedrock, which takes only the `coordinator` type.

**Step 1: create the agent.** No roster and no advisor are listed, since dynamic workflows need neither.

```python
agent = client.beta.agents.create(
    name="Contract Reviewer",
    model="claude-opus-5-6",
    system="You review contracts. When you're asked to review more than a few contracts, start a workflow run that reads them in parallel and combines the findings. Review one or two contracts yourself, without a run.",
    tools=[{"type": "agent_toolset_20260401",
            "default_config": {"permission_policy": {"type": "auto"}},
            "configs": [{"name": n, "enabled": False} for n in ("web_fetch", "web_search")]}],
    multiagent={"type": "multiagent_20261001", "workflows": {"type": "enabled"}},
)
```

**Step 2: open a session with a budget,** because every agent in a run uses tokens.

**Step 3: ask for a review of two contracts.** The prompt's last sentence covers this request and directs the agent to do the review itself.

**Step 4: ask for a review of thirty.** The prompt now directs the agent to start a run. A workflow is a program the agent writes to run many agents in phases. It fits work with many pieces, parallel work, and long tasks that should finish sooner. Follow the run phase by phase and read a few of its threads.

**Step 5: ask where the run's agents came from.** A workflow has two sources: existing agents named in `workflows.predefined_agents` (up to 20, in the same entry forms as `subagents.predefined_agents`), and agents it defines itself while `workflows.inline_agents` is enabled. This agent lists none, and `inline_agents` defaults to enabled, so the workflow defines them. Adding a roster would not change that, as a workflow doesn't use the roster.